**Worked example: finding each member's spend limit on Claude Enterprise**

A company on a Claude Enterprise plan wants a modest baseline for everyone and more headroom for its research team, so it sets the Multi-group spend limit to "Higher group limit." Had it wanted a wide limit with stricter subgroups, "Lower group limit" would have been the fit.

In Organization settings > Usage, an Owner opens "By group/tier," clicks the menu button beside "Staff," chooses "Edit limit," selects "Member limit," enters $50, and clicks "Save." She does the same for "Research" with $200. "No member limit" is the other option on that form.

Limits resolve as individual first, group second, and none otherwise:

| Member | Groups | Individual limit | Effective limit |
|---|---|---|---|
| Ana | Staff | none | $50 |
| Ben | Staff, Research | none | $200, the higher group limit |
| Chloe | Staff, Research | $80 | $80, as individual limits apply regardless of groups |
| Dev | no group with a limit | none | no spend limit |

Under "Lower group limit," Ben would have had $50, while Chloe and Dev would be unchanged.

Midway through the month, the Owner also gives Research a pooled budget, a single monthly budget the group shares. Only spend after its creation counts toward it, and it resets every month.

To see how these limits are playing out, she looks at "Blocked by a spend limit" at the top of the Usage page. That view is built for usage-based Enterprise plans. If her organization had no usage-based seats, it would show just how many members are blocked or near their limit at the moment.